A developer who wants a snapshot or screen-share detection in a Toolkit-based Zoom Video SDK app has a question to settle: is the feature exposed by the Toolkit, or does it require the underlying SDK APIs? The partner-built Zoom plugin in Anthropic's knowledge-work-plugins repository recommends confirming this for any custom need, while most lifecycle and rendering work stays with the Toolkit. The guidance comes from the "UI Toolkit Notes" of the plugin's Video SDK session lifecycle reference and applies to apps using the Zoom Video SDK UI Toolkit.